**Where the merchant tools' descriptions come from on Managed Agents (anthropics/commerce-agents)**

The descriptions attached to merchant tools such as `search_listings`, `stage_price_update` and `apply_change` are loaded when the server that exposes those tools starts up. Their origin is `merchant_agent.tools.registry`, the same registry from which the custom tools in the manifest `agent.yaml` are derived. The component doing this loading in the anthropics/commerce-agents repository is the reference MCP server that fronts the back-office systems for the hosted merchant agent, `merchant-mcp-server`.